**What goes into the `anthropic-beta` header for organization webhooks**

Three inputs make up the `anthropic-beta` header when Terraform reads an Anthropic organization webhook endpoint. The value `webhooks-2026-10-07` is always included, so it does not have to be configured. The provider's `betas` are sent as well. Any further values come from an optional List of String on the data source itself, which is the `betas` argument of `anthropic_beta_organization_webhook` in the Anthropic Terraform provider (public beta).